The owner of an online mattress store asks what stops the new chat assistant from promising a discount, praising a rival brand or guessing at next year's range. The developer has no written rules yet. A starting list exists in Anthropic's Python example of a Claude support chatbot for an insurer, running on Claude Opus 5.6. Its five numbered guardrails limit information to listed insurance types, politely decline types that are not offered, forbid speculation about future products or company plans, forbid unauthorized promises or agreements, and ban mentions of competitors:

```python
ADDITIONAL_GUARDRAILS = """Please adhere to the following guardrails:
1. Only provide information about insurance types listed in our offerings.
2. If asked about an insurance type we don't offer, politely state
that we don't provide that service.
3. Do not speculate about future product offerings or company plans.
4. Don't make promises or enter into agreements it's not authorized to make.
You only provide information and guidance.
5. Do not mention any competitor's products or services.
"""
```

Rules 3 to 5 address the owner's concerns unchanged, while rules 1 and 2 need mattress wording.